**Our Inference hooks server only scans files. Can I have it return an error for anything that isn't a file?**

Avoid that, because it would defeat automatic recovery. Inference hooks (Claude Enterprise) has a circuit breaker that stops contacting your AI security server after sustained failures. Following a trip, Anthropic sends background test requests to see whether the server is healthy again, and that test request is a prompt.

A server built solely for file checks (beta) therefore has to answer this prompt as well. The breaker resets on its own only when the test gets a valid verdict, and either allow or deny qualifies. A server that errors on every prompt leaves the breaker tripped while the recovery checks continue.